**Q: My HubSpot search with `IN` on a city property came back empty with no error. I copied the capitalized names exactly, so there really are no matching records, right?**

Not necessarily, because the capitalization is a likely cause. In HubSpot CRM search (`POST /crm/v3/objects/{type}/search`), the values given to the `IN` or `NOT_IN` operator for string properties must be lowercase, or they silently match nothing. The hubspot-api skill's endpoint reference in Anthropic's claude-tag-plugins repository stresses this rule. The failure is silent, so an empty result can look like a real absence of records. Lowercase each entry in the `values` array and search again:

```
values: ["Boston"]   silently matches nothing
values: ["boston"]   lowercase, as required
```